**Installation step for kotlin-lsp**

The kotlin-lsp plugin for Claude Code, Anthropic's Kotlin language server plugin, has one documented installation step: installing the Kotlin LSP CLI, a command-line tool. The command is:

```bash
brew install JetBrains/utils/kotlin-lsp
```

For more information on the language server, the plugin's README links to the Kotlin LSP project at github.com/Kotlin/kotlin-lsp.